**Q: Who is Bigdata.com for Claude aimed at, and how much setup should I budget for?**

Bigdata.com's Claude marketplace listing says it is built for investors, analysts and portfolio managers. It names the jobs it has in mind: stock research, earnings previews and recaps, pre-FOMC briefings, competitor tracking and due diligence. A portfolio manager preparing a briefing ahead of an FOMC meeting, or an analyst writing an earnings recap, is squarely the intended user. On setup, the listing claims there is nothing to budget for, stating "Connects in seconds, no setup." That speed and ease is the listing's own description of adding Bigdata.com to Claude.